**Is it true that Quantium's own bottleneck was finding people rather than finding AI work?**

Yes. In his Q&A with Anthropic, Justin Spratt, Executive, AI Partnerships at Quantium, said "The bottleneck today is actually hiring." The AI and data analytics company, headquartered in Australia, was bringing roughly 100 new AI-skilled people into an organization of 1,200+ people, and Spratt said this was just to keep pace with the work in front of it. He raised the point while explaining that the pull for Quantium's AI consulting came from more verticals than people assume, including mining alongside retail and financial services.